Rate-limit errors have started hitting an insurance-quote startup's export job, and the developer suspects another team's script is using up the Compliance API's 600 requests per minute, which all keys in a parent organization share. The Activity Feed can show which keys are calling. Scope the query to `compliance_api_accessed` activities, using a key with the `read:compliance_activities` scope:

```bash
curl --fail-with-body -sS -G \
  "https://api.anthropic.com/v1/compliance/activities" \
  -H "x-api-key: $ANTHROPIC_COMPLIANCE_ACCESS_KEY" \
  -H "anthropic-version: 2026-10-21" \
  --data-urlencode "activity_types[]=compliance_api_accessed" \
  --data-urlencode "limit=5000"
```

In the client, keep the activities whose `actor.type` is `api_actor` and read `actor.api_key_id` from each. That value attributes the access to a specific Compliance Access Key or Admin API key. Counts grouped this way can have gaps, since some Compliance API calls, even successful ones, produce no activity.